A plant manager told the investigating attorney that he never discussed the complainant's medical leave with anyone. A week later a batch of his emails arrives, and the attorney wants any message that undercuts that statement. Two pull criteria in the internal-investigation skill of Anthropic's claude-for-legal repository (employment-legal plugin) apply. Pull criteria are the tests that decide which documents become log entries.

Under the fifth, Claude is told to surface any document whose language contradicts an account already in the log, and to flag both the specific contradiction and the log entry it conflicts with. Under the sixth, it surfaces language that would be sensitive in litigation: discriminatory terms, threats, discussions of protected characteristics or activities, and financial irregularities matching the allegation pattern. An email in which the manager talks about the leave would be flagged against the entry recording his denial.